**Why won't the Token endpoint field take our other public domain?**

*Sign-in lives on `sso.example.corp`, but our token service is published on a separate public host. It's https and on the internet. Tunnel OAuth configuration in Claude Enterprise should accept that, shouldn't it?*

Being public isn't sufficient. For an MCP tunnel connector, the token and registration fields accept URLs in two places only: under `tunnel.anthropic.com`, or on the same origin as **Authorization endpoint**. Origin means scheme, host and port, so all three have to match, and a public `https://` URL must also be one that Claude can reach.

The limit exists because Claude sends the token exchange and the client credentials to those URLs. Your separate host is a different origin, so it doesn't qualify. Use the endpoint's URL on a route's tunnel hostname, such as `https://auth.abc123.tunnel.anthropic.com/oauth/token`.